An operations engineer at a warehouse-robotics vendor is drawing the system diagram for a shift-report generator and wants the location of model inference to be an explicit, recorded setting rather than a blank box. A few trial runs should use a different location.

Claude Managed Agents (beta) lets you pin inference geography, its control for data residency, with `model.inference_geo` on the agent. Because `model` is a field of the agent object, the value is set when the agent is created or through an update with `POST /v1/agents/{id}`, which produces a new version while running sessions keep their pinned one.

The trial runs can use a per-session override. This goes through the session's override of agent configuration, since `model` must not be passed to `sessions.create()` as a top-level field. The setting is also subject to roster uniformity, a constraint to check when the agent coordinates a roster of other agents.